Claude needs to know how to handle what a channel sends: which events will arrive, whether a reply is wanted, and, if so, how replies should be routed. A channel, the MCP server that pushes events into a Claude Code session, supplies this guidance as text that Claude Code hands to Claude as context at connection time. That text goes in the server's `instructions` option. The channels feature is a research preview that Team and Enterprise organizations have to turn on explicitly.